A student who needs to confirm which bar exam a jurisdiction gives can look under "Exams" at https://www.ncbex.org/, the NCBE's website. Subject lists sit on separate pages: https://www.ncbex.org/exams/nextgen holds the NextGen Bar Exam outline, while https://www.ncbex.org/exams/mbe and https://www.ncbex.org/exams/mee cover the MBE and MEE subjects of the traditional Uniform Bar Exam. These are the addresses that Anthropic's `bar-prep-questions` skill, in the law-student plugin of the claude-for-legal repository, gives when it treats the NCBE as authoritative.